**Q: I'm building a little dashboard and want the newest events from my Managed Agents session at the top. Do I have to reverse the list myself after fetching it?**

The API can sort them for you. The List Events endpoint for Managed Agents sessions, in beta on the Claude API, has an optional `order` query parameter that accepts `"asc"` or `"desc"`. Send `desc` to get the most recent events first:

```
GET /v1/sessions/{session_id}/events?order=desc
```

If you leave `order` out, it defaults to `asc`, which is chronological, oldest first. In both directions the sort key is each event's `processed_at` timestamp.